**My help articles aren't stored in Zoom. Does the Zoom plugin for Claude have anything on keeping Zoom Virtual Agent up to date with them?**

Yes. The partner-built Zoom plugin in the GitHub repository anthropics/knowledge-work-plugins, a Claude plugin for planning, building and debugging Zoom integrations, includes a use case titled "Virtual Agent Knowledge Base Sync Pipeline". It is written for the situation where knowledge content lives outside Zoom and has to stay synchronized so that Zoom Virtual Agent responses can draw on it. The use case sits among the plugin's general use cases, at `partner-built/zoom-plugin/skills/general/use-cases/virtual-agent-knowledge-base-sync-pipeline.md`, and it describes when to use the flow, which skills to chain and a six-step typical flow.